**Claude Cowork: following a task in progress**

Claude Cowork lets a user either watch Claude work or step away while a task is underway. At each step, Claude walks through what it is doing and surfaces its reasoning so that the user can follow along. If the work is heading in the wrong direction, the user can jump in mid-task and course-correct.